After moving to a new Linux machine, Omar finds that Claude's replies in Claude Code carry their markdown formatting again. His project's cleanup script is still registered, and the session shows no error at all.

The script is a MessageDisplay hook, which swaps in replacement text as an assistant message renders. When such a script fails, Claude Code falls back to displaying the original text. It notes the failure only in debug output and says nothing in the session, so a broken hook looks the same as having no hook.

His Bash script pipes each batch through `jq`, and a missing `jq` is one cause of exactly this failure. Omar should look in Claude Code's debug output for the failure, check that `jq` is installed on the new machine, and confirm that the script is executable with `chmod +x`.